Eight parts make up the body of a runbook written to the template in Anthropic's Operations plugin. The document begins with Purpose and Prerequisites, moves to the Procedure itself, and then gives Verification. Troubleshooting, Rollback and Escalation follow, in that order, and History comes last. This sequence, formatted as Markdown, is the output template of the plugin's `/runbook` skill, kept in the anthropics/knowledge-work-plugins repository on GitHub.